**Our backend creates agents with the server API key on self-hosted Claude Managed Agents. Who will see those agents in the web console?**

Only administrators. An agent or session that was created with the server API key appears in the console to administrators and to nobody else. The quickstart's agent and session are an example of this.

People with the `developer` or `user` role see only the agents and sessions they created under their own sign-in, and something made with the server API key doesn't count as that, even if they ran the code themselves. Signing in with the key isn't a workaround either, because the console doesn't accept the server API key.